**My coworker and I both have our own Claude Max plans, but she got three Fable resets and I got one. Why?**

The count depends on how long each of you has been a paid subscriber. For the Claude Fable 5.2 launch on November 9, 2026, Fable limit resets (each one restores usage spent on Fable models) are allotted like this:

- Less than six months: one reset
- Six to 12 months: two resets
- More than 12 months: three resets

This scale covers Max plans, Ultra plans, premium seats on Team plans, and premium seats on legacy seat-based Enterprise plans, except HIPAA-ready Enterprise plans. Paid billing had to be in place before November 9, 2026 at 10:00 am PT.